**Where fallback credit is available**

Fallback credit is a beta feature of Claude Platform for requests that one model refuses and another model then retries. The refusal can carry a token, and a retry on a fallback model that redeems the token is credited for the part of the prompt that the first model read from its cache. The beta header that turns it on is `fallback-credit-2026-07-01`.

Ten models support the feature:

- `claude-fable-5-2`, `claude-fable-5-1` and `claude-fable-5`
- `claude-mythos-5-2` and `claude-mythos-5-1`
- `claude-opus-5-6`, `claude-opus-5-5` and `claude-opus-5`
- `claude-sonnet-5-6` and `claude-sonnet-5-5`

Its status is beta on every platform that offers it: the Claude API, Amazon Bedrock (bedrock-runtime included), Claude Platform on AWS, Microsoft Foundry, and both the Anthropic managed and the Google managed variants of Claude Models on Google Cloud.

Two of these environments tie the token to something different. Amazon Bedrock and the Google managed variant of Claude Models on Google Cloud have no workspaces, so there the token is bound to your caller identity.

Timing of the header matters. The token comes back with the refusal, so the first request has to send the beta. When the token field is absent from a refusal, add `fallback-credit-2026-07-01` to the first request. A field that is present but `null` points elsewhere: most often, the refused request read nothing from the cache. In either case the refusal in hand has no token, and its retry goes out without one.